After a reorganization, an IT manager at a holding company needs two answers: which business units sit under the company's main account, and who belongs to each of them right now.

Two calls in Anthropic's Compliance API cover this, one for each question:

```
GET /v1/compliance/organizations
GET /v1/compliance/organizations/{org_uuid}/users
```

The first lists the organizations under the parent organization. The second lists the current user members of one organization, which is identified by the `{org_uuid}` placeholder in the path. Because the users endpoint works on a single organization, the manager starts with the list of organizations and then calls the users endpoint once for each unit he wants to check. The membership he gets back describes the users who are members at present.